Anthropic's "A guide to the anatomy of effective commerce agents" (September 2, 2026) reports two observations from its authors about prompt caching. The best commerce deployments they had seen ran at 90–99% cache hit rates, and they advise designing for that range from the start. Their experience also showed a speed benefit: cached token reads were around 1.5 to 2x faster at ~100k tokens, with relatively linear scaling as the number of tokens grew.